A genealogy service summarizes old letters with the Claude API. In its speed tests, a quick setup scores just under the required quality and another scores just over, and the developer is ready to discard the first and ship the second.

Neither call is made yet in a measured latency search, where many latency changes are compared on an eval. The noise, meaning the gap between two runs of the unchanged current setup, sets a zone around the quality bar. A configuration (a combination of model, effort and thinking) whose point estimate sits inside that zone gets another pass over the tasks before it is accepted or rejected. This applies on both sides of the bar.

If the estimate is still inside the noise after the extra pass, the report lists that configuration as undecided.